**Examples in a prompt**

Examples included in a prompt improve Claude's performance on complex tasks, according to the evaluation set of the Claude Cookbook guide "Retrieval augmented generation" (July 2, 2024, written in the Claude 3 era). They help in three ways: they reduce misinterpretation, they keep structure and format consistent, and they produce more accurate outputs.